`println!("{}", message)` was the first attempt of a developer whose chess-coaching tool should display the coach's commentary after each game. The coach is an agent in a Claude Managed Agents session (beta), and the tool reads the session's event stream with the Rust SDK.

An agent's reply is not a single string. The `AgentMessage` event holds `content`, a sequence of blocks of type `BetaManagedAgentsAgentMessageContentBlock`, and the words are in the `Text` blocks. Loop over the content, take `block.text` from each `Text` block, and let `if let` pass over every other block type:

```rust
use anthropic::types::beta::sessions::events::{
    BetaManagedAgentsAgentMessageContentBlock as Block,
    BetaManagedAgentsStreamSessionEvents as Event,
};

match event {
    Event::AgentMessage(message) => {
        for block in message.content {
            if let Block::Text(block) = block {
                println!("{}", block.text);
            }
        }
    }
    _ => {}
}
```

The `event` value comes from `stream.try_next().await?` in the reading loop.